**Legacy ZDR** is an option that a Claude Platform workspace can't switch to after a customer-managed key (CMEK) has been attached to it. A CMEK is a key in your own key management service that Anthropic uses to encrypt your data. Because the attachment is permanent, removing the key to regain the switch isn't possible either, so the restriction is worth knowing before you attach.